**Square in the quarterly mode of tax-season-organizer**

In its quarterly mode, the tax-season-organizer skill of Anthropic's Small Business plugin takes the profit and loss statement (P&L) from the ledger and never substitutes Square data for it. Square's payments list gives gross card receipts for the period, which the skill treats as useful only for cross-checking that the ledger's income line is not missing a location. The pull has to include all locations, because calling Square's `ListPayments` without `location_id` returns only the main one.